Claude Code found a specific niche at Stripe, where it was one of six AI coding assistants the company had enabled. According to Anthropic's customer case study, it appealed to developers who wanted a capable assistant that fit into their existing command-line workflows. Those developers could adopt it without being required to switch editors.